From a terminal, whether through raw HTTP with cURL or through the CLI, a developer talking to the Claude API has no `tool_runner` helper in the loop. That helper is the place where an SDK summarizes history on the client, and HTTP offers no direct counterpart to it. The alternative moves the work to Anthropic's servers and removes the need for integration in an SDK. Its name is server-side compaction.